`error.type` identifies an error that arrives in a started Claude API stream. By then the API has answered with HTTP 200, so the error travels as an error event, and its status is that 200 or is absent. Neither a branch for one HTTP status nor a branch for one error code's class catches it. The possible values to check for are the types documented for the API's HTTP errors, for example `overloaded_error`.